**Reading bar lengths in the timeline of a Claude Managed Agents trace**

Observability platforms often draw an OpenTelemetry trace as one bar per span, indented under its parent. Four shapes in a Managed Agents trace can look like errors at first sight. The description follows an example trace of one chat request, with both SDK tracing and API tracing set up.

**A bar that spans almost everything.** When the application starts the Anthropic SDK's session tool runner, the runner lists and streams the session's events. In the example, `anthropic.sessions.events.stream` runs for nearly the full trace, and `anthropic.sessions.events.list` is a brief bar at the beginning.

**Rows that come in pairs.** Each Sessions API request shows the same name twice. The upper row has the kind `CLIENT` and is emitted by the SDK in the application. The row indented below it has the kind `SERVER` and is emitted by the Claude API. In the example, the client rows hang under `POST /chat`, a span from the application's own code. The client rows, and the `anthropic.custom_tool_use` row for a custom tool, need SDK tracing.

**A child that outlasts its parent.** Every agent turn has an `anthropic.session.turn` span. A turn started by a request such as `sessions.events.send` is the child of that request's server span, and the turn can carry on after the server span has closed.

**A turn inside a turn.** In the example, the first turn span holds a second `anthropic.session.turn`. That inner span is a turn on another thread, and it has an `anthropic.model_request` span of its own.

Managed Agents tracing works with all models on the Claude API, Claude Platform on AWS, and Claude Models on Google Cloud (Anthropic managed).